Logs from a fitness app's training-plan agent show something that looks like a bug. Each time the fast model asks the stronger one for help, the recorded arguments are blank, and the developer suspects that her logger is dropping the question.

Nothing was lost. In the Messages API advisor tool (beta header `advisor-tool-2026-03-01`), the executor model's call to the advisor model always has an empty `input`:

```json
{"type": "server_tool_use", "id": "srvtoolu_abc123", "name": "advisor", "input": {}}
```

The executor only signals when it wants advice, and it can't hand the advisor anything through that field. The server assembles what the advisor sees from the transcript: the system prompt, tool definitions, earlier turns and tool results, and the executor's text so far in the turn. Details such as an athlete's race date reach the advisor from there. A plan that exists only in the executor's thinking blocks might not reach it.